The usage dashboard of an online-course builder shows something odd: a one-line prompt to Claude Sonnet 5.6 led to a large input count. The developer suspects a bug that resends old conversations.

The explanation is the billing of Resumable Messages, the beta (header `resumption-2026-10-08`) that the builder uses to finish long course modules over several requests. Each resuming request, meaning each request that carries a resumption token, counts the output the turn has already produced as input. The second request counts the first response's output, and the third counts the output of both earlier responses. A module that pauses several times therefore costs more than its prompt and final text alone suggest. The API also bills every request that it serves, including retries. Include the earlier output in cost estimates, and set a budget for each turn.